**Every old Claude Code version is piling up under `~/.local/share/claude/versions/`, and `claude doctor` says something about my launcher. Are these related?**

They probably are, if you replaced `~/.local/bin/claude` with a custom launcher script on macOS or Linux. The launcher is the file you run when you type `claude`, and the native installer normally manages it as a symlink. When it's your own script instead, Claude Code has no way of knowing which version the script depends on, so it holds on to every installed version.

To check, run `claude doctor`. With a custom launcher in place, it reports that the launcher `was not created by the native installer`.